**Q: I'm new to Anthropic's plugins and saw something called customer-research. What is it, and where does it come from?**

It is a skill in the customer-support plugin, which Anthropic publishes in its knowledge-work-plugins repository on GitHub. The skill has Claude carry out multi-source research on a customer question, a product topic or an inquiry about a particular account. Claude then synthesizes what it found across all available sources, with clear attribution showing where each finding came from and confidence scoring showing how far the answer can be trusted. The plugin that contains it is designed primarily for Cowork, Anthropic's agentic desktop application, though it also works in Claude Code.